Three thresholds determine whether Claude Code can open a Jupyter notebook in one pass. A file over 100 MB is refused. Cells totaling more than 256 KB produce an error, and so do cells that exceed the per-call token limit. After that error, Claude can request a range of cells using `offset` and `limit`, provided Claude Code is v2.1.346 or later. A notebook under all three thresholds comes back complete, outputs included, from the Read tool that handles `.ipynb` files.